A single run of `supplier-escape-to-alternate-source`, a Claude for Manufacturing skill, produces two separate artifacts for different audiences, not one page with two sections. Quality receives the corrective action record: the nonconformance report (NCR), the containment plan and the 8D. Supply Chain receives the supplier signal and the sourcing package: the request for quote (RFQ), the missing-items list, and the candidate suppliers with any single-source risk flagged. The run also yields a cover email per supplier and, where parts reached a customer, an escape notification draft.